**Q: I ran the single-cell-rna-qc skill on my scRNA-seq dataset and it barely removed any cells. I assume the defaults are supposed to be strict, so is something broken?**

Probably nothing is broken, because the defaults are not meant to be strict. The single-cell-rna-qc skill, part of the bio-research plugin in Anthropic's knowledge-work-plugins GitHub repository, advises being permissive when filtering single-cell RNA-seq data. Its default thresholds intentionally keep most cells, and the stated reason is to avoid losing rare cell populations. The skill's `scripts/qc_analysis.py` pipeline describes its MAD (median absolute deviation) filtering step as permissive outlier detection. To see the current default values, run:

```bash
python3 scripts/qc_analysis.py --help
```